**`CLAUDE_CODE_PLUGIN_PREFER_HTTPS`**

`CLAUDE_CODE_PLUGIN_PREFER_HTTPS=1` makes Claude Code always clone over HTTPS when a private plugin marketplace is given as GitHub `owner/repo` shorthand. Without it, Claude Code first checks whether your SSH key authenticates to `github.com`. It clones over SSH when the key does authenticate and over HTTPS when it doesn't. Setting the value to `1` skips that check.

```bash
CLAUDE_CODE_PLUGIN_PREFER_HTTPS=1
```